The proxy of an MCP tunnel (Claude Platform, research preview) has to be told where to listen, which tunnel domain it serves, where its certificate and key are, and which server each name leads to. In the quickstart it listens on `:8080`, and the name `echo` leads to the sample server, making that server reachable at `https://echo.<your-tunnel-domain>/mcp`.

```yaml
listen_addr: ":8080"
tunnel_domain: ${TUNNEL_DOMAIN}
tls:
  cert_file: /data/tls.crt
  key_file: /data/tls.key
routes:
  echo: http://hello-mcp:9000
```

The shell fills in `${TUNNEL_DOMAIN}` as it writes these settings to `config/mcp-proxy.yaml`.